A marketing agency's staff brainstorm campaigns in claude.ai. A developer there writes a tool that gathers past chats, uploaded files, and projects through Anthropic's Compliance API, and he wants to know how long that material will remain available to collect.

This content does not have one fixed lifespan set by the Compliance API. Chat, file, and project content from claude.ai follows the organization's own retention policy. A user can shorten that for a given item by deleting it sooner.

The policy is set in claude.ai: open **Organization settings**, then the **Data and privacy** page, at `https://claude.ai/admin-settings/data-privacy-controls`.

The developer should find out what period the agency has configured there and schedule his tool around it. He should also allow for an item disappearing before the period ends because its user deleted it.